`query()` in the Python Claude Code SDK, later renamed the Claude Agent SDK, started accepting Message input in version 0.0.16, in addition to the string prompts it already took. The same version changed how the SDK handles a missing cwd (current working directory): it began raising an explicit error if the cwd does not exist.